**Async tools on the Messages API**

Async tools, launched on the Messages API on December 9, 2026, let your application answer a slow tool call right away. The immediate answer is a `tool_result` block whose `status` is `"running"`. On a model that supports async tools, Claude keeps working, and you send the tool's result when it's ready. The feature includes a wait tool, which you declare in `tools`. Claude calls the wait tool when it has nothing else to do or say until a result arrives. Support depends on the platform and the model.